**Q: Someone told me Anthropic's context editing only trims token usage a little and doesn't change whether an agent finishes its job. True?**

Anthropic's reported results say otherwise on both counts. In a 100-turn web search evaluation described on September 29, 2025, context editing reduced token consumption by 84%. It also enabled agents to complete workflows that would otherwise fail due to context exhaustion, that is, running out of room in the context window.

Context editing is the Claude Developer Platform capability that automatically clears stale tool calls and results when an agent approaches token limits. The 84% figure is Anthropic's own and comes from that specific 100-turn web search evaluation.